# Troubleshooting Guide: Symptoms Addressed in Claude Code 2.1.332

Find the symptom, then read what Claude Code 2.1.332 changed about it.

**A turn ends with "ZlibError fetching".** This raw text appeared when a proxy or gateway cut or damaged a compressed response. From 2.1.332 the turn ends with an error in plain words.

**Every message fails with a 413, and so does `/compact`.** The cause was a long conversation behind a proxy or gateway that enforces a request size limit. The release improved recovery from that state.

**Part of a session wasn't saved.** VS Code and Desktop's Code tab gained a warning for this case, and the warning explains how to save the session with `/compact`.

**A resumed session lacks its earlier messages.** The terminal already showed a notice when earlier messages weren't loaded. VS Code and Desktop's Code tab received the same notice in 2.1.332.

**Ctrl+V won't paste an image on Linux.** When images can't be read from the clipboard, the message names the package to install, either `wl-clipboard` or `xclip`.

**Glob is slow in a large local folder on Windows.** On machines with 6 or more CPUs, folders are walked in parallel. A search that stops at its time limit lists what it found.

**Requests on Google Cloud's Agent Platform reach an unexpected region.** The release changed `sonnet` and background requests to read `VERTEX_REGION_CLAUDE_5_5_SONNET`. An environment that sets only the `4_5` variable sends them to `CLOUD_ML_REGION` or `us-east5`, so set the `5_5` variable to choose their region.